**Testing a server connection before the credentials arrive**

An intern, Mei, has finished a tool server for her team's inventory data, but nobody has issued her Anthropic credentials yet. She assumes that testing must wait. It does not have to, because the TypeScript client from the Model Context Protocol (MCP) tutorial "Build an MCP client" connects first and looks for the key second.

With no `ANTHROPIC_API_KEY` set, the client still connects to the MCP server and lists its tools, which confirms that the connection works. It then prints this and exits without starting the chat loop:

```text
No ANTHROPIC_API_KEY found. To query these tools with Claude, set your API key:
  export ANTHROPIC_API_KEY=your-api-key-here
```

Mei can therefore verify her start command and tool list today. Asking Claude questions that use those tools requires the API key, which comes from the Claude Console.